**In-use list after reverting to the old CA**

The in-use list, compiled before revoking a certificate authority (CA) on a Claude Enterprise MCP tunnel, may need the new CA's fingerprint after you revert to the old CA. It does when a proxy, including one on an added host, might still serve a certificate that came from the new CA. The alternative to listing it is to complete the return to the old CA on each host first. Research preview tunnels need release 3.0.0 or later.